The help desk lead at an accounting firm is tired of Claude Desktop changing under staff during busy weeks. She wants fewer updates, arriving some days after others have had them, without pushing every version by hand.

Claude Desktop's managed configuration has an enum key for this, `releaseChannel`, available since version 3.1623.0. It takes two lowercase values:

- `stable`: devices take each release as it rolls out. This is the default and also applies when the key is unset.
- `staggered`: devices update less often, usually on Thursdays, and are typically 7 to 14 days behind `stable`.

She sets `releaseChannel` to `staggered`. The cost is that these devices receive features and fixes later than `stable` devices, and that includes security fixes. The key does nothing on Linux or Microsoft Store installs, and users who sign in to Claude.ai follow `stable` unless their organization manages Claude Desktop from the Admin Console.